Elena's travel-planning server fetches data from a calendar API and a maps API. To save effort, she forwards whatever token the caller sent. Her coworker's server fronts a third-party login with a single fixed app ID shared by all callers.

Both are OAuth-protected MCP servers, and each design meets a named topic in MCP's security guidance.

Elena's case is Token Passthrough. An MCP server that calls other APIs must get a separate token for each of them, so she needs one for the calendar API and another for the maps API.

Her coworker's case is the Confused Deputy Problem. An MCP server that proxies OAuth with one static client ID must get the user's consent for each MCP client. MCP's Security Best Practices describes the attacks and how to prevent them.